# On-call handover: nightly menu extraction batch on the Claude API

**What the job does.** Each night it submits a message batch, a group of Messages API requests, asking Claude Haiku 4.5 to transcribe restaurant menus. The photos are hosted online, so each `image` content block uses the `url` source type rather than `base64`.

**Dependency to know about.** Reading an image from a web address works only while an organization admin has left **Allow images and PDFs by URL** on. With that setting off, every request in the batch that includes an image or PDF with a `url` source comes back with an `errored` result. Base64 and Files API `file_id` sources continue to work, so they are the fallback.

**Which switch to check.** The setting lives on the **Capabilities** page of the Claude Console. That page also carries separate settings for web search, web fetch, and the MCP connector. When asking an admin what changed, name **Allow images and PDFs by URL** exactly, because the other three are different controls.

**Limits to check when adding restaurants.**

- Formats: JPEG, PNG, GIF, and WebP.
- Images per API request: up to 600, or 100 on models with a 200k-token context window. The cap on claude.ai is 20 per turn, which matters only for manual spot checks there.
- More than 20 images in one request triggers a stricter dimension limit on every image in it. Keeping both sides at or under 3,000 px, or sending 20 or fewer image and document blocks, stays inside it.
- Size on the Claude API: 10 MB per image (base64-encoded) and 128 MB for the whole request. The request limit can be reached before the image count is.